# How to Delete One Version of a Skill with curl on the Claude API

These steps remove a single version of a skill by calling the Claude API's Delete Skill Version endpoint, `DELETE /v1/skills/{skill_id}/versions/{version}`, from a shell.

**1. Set three environment variables.** Put the skill's identifier in `SKILL_ID`, the identifier of the version to remove in `VERSION`, and your API key in `ANTHROPIC_API_KEY`.

**2. Send the request.** The key travels as a bearer token in the `Authorization` header.

```bash
curl https://api.anthropic.com/v1/skills/$SKILL_ID/versions/$VERSION \
    -X DELETE \
    -H 'anthropic-version: 2026-10-21' \
    -H "Authorization: Bearer $ANTHROPIC_API_KEY"
```

**3. Read the response.** A successful call comes back with status 200 and a `DeletedSkillVersion` object, which has three fields named `type`, `skill_version_id` and `id`:

```json
{
  "id": "id",
  "skill_version_id": "skill_version_id",
  "type": "skill_version_deleted"
}
```

The `type` field names the kind of object that was deleted. For Skill Versions its value never varies: it is always `"skill_version_deleted"`.

**4. Handle failures.** If the status is 400, look at `error.details.error_code` in the response body. Delete Skill Version has two codes that can appear there, `claude_code_key_creator_not_member` and `organization_on_hold`, both with HTTP status 400. A script should also be ready for the general HTTP errors, since any method of the Claude API can return those as well.